# Decision guide: which Windows record answers your question about a Claude for M365 problem?

Claude for M365 runs inside Office apps, and Windows and Office keep several records of trouble in those apps. Pick the record by the question you need answered.

**"Did this happen, and how often?"** Use Reliability Monitor, a daily timeline of app crashes and hangs. Press Windows+R and run:

```text
perfmon /rel
```

**"Did the application really crash?"** Use Event Viewer, under Windows Logs, then Application. An entry with Event ID 1000 at the Error level is, according to Microsoft Learn, the crashing event itself. It also names the faulting module.

**"Where is the report for the whole machine?"** Use Windows Error Reporting, which keeps a report for each crash or hang. Its machine-wide storage sits under `%ProgramData%\Microsoft\Windows\WER`, and the folder to open is `C:\ProgramData\Microsoft\Windows\WER\ReportArchive`. A report may be in the signed-in user's folder instead.

**"Did an add-in overload the processor or throw an error?"** Use the Office Telemetry Log. Its add-in events include "Add-in used too much CPU" and "Add-in encountered runtime error". It records events only after the `EnableLogging` policy is on.

**"Can I still rely on Office telemetry at all?"** The log, yes. Office Telemetry Dashboard is the part whose removal from Microsoft 365 Apps for enterprise Microsoft has documented. The Office Telemetry Log stays available on client devices running Windows.

**"Which of Claude's steps failed?"** If you have a custom OpenTelemetry collector, search it for traces at the time of the problem.